Marisa runs IT for a logistics firm, and her director has asked whether she can decide if staff may open the company's AI workspace from the apps on their phones. The firm uses Claude on a Team plan, and Marisa is an Owner of the organization.

She can make that decision. Owners on Claude Team and Enterprise plans can now control whether members reach their organization from the Claude mobile apps. The control lets an Owner restrict that access or block it.

To change it, Marisa opens Organization settings and uses the menu labeled Mobile app restriction. It offers three options: No restriction, Block unmanaged apps, and Block all mobile apps. The setting has no effect on Claude on the web or on Claude Desktop.